A spending dashboard that shows $41,280 where the organization spent $412.80 has read cents as dollars. The Claude Enterprise Analytics API sent `"41280.000000"`, and the dashboard skipped the division by 100. The fix is to parse the text with a decimal type and then divide. Binary floating-point parsing is a poor choice for figures that might go beyond several million dollars. The rule behind this is the format of the API's amount fields: decimal strings, denominated in cents.